A charter-ferry company quotes only for groups of at least 100 passengers. Its developer declares `minimum: 100` on the headcount field and also pastes "must be 100 or more" into the field's description, so that Claude sees the rule somewhere.

Most Claude SDK helpers for structured outputs, the feature that makes a response follow a JSON schema, make that second edit themselves. Constraints the feature doesn't support, for example `minimum`, `maximum`, `minLength` and `maxLength`, are removed from the schema before it is sent. Each removed constraint is then added to the description of its field.

For the ferry schema, Claude receives headcount as a plain integer, and the description gains the text `{minimum: 100}`. The developer can declare the constraint once and drop the pasted sentence. None of this applies to the Java SDK, which leaves schemas untransformed and rejects unsupported constraints in its local validation.